Connector policies (Blocked, Always ask) are set in Organization settings > Connectors on Claude Team plans. In the unified Claude experience, which combines chat and Cowork, Anthropic enforces them outside the cloud environment, on every connector call. Two beta settings sit in the same place. File uploads to connectors controls whether Claude can send files to connected apps, and File downloads from connectors controls whether it can save files from them. Both are off by default.